An hourly deployment is paused at 10:30 and brought back at 14:15. The occurrences at 11:00, 12:00, 13:00 and 14:00 stay skipped, and the next scheduled session starts at 15:00. Claude Managed Agents (beta) does not backfill missed triggers for scheduled deployments, which start agent sessions according to a cron expression. The operation that brought the schedule back is unpause, `client.beta.deployments.unpause(deployment.id)` in the Python SDK, and it also clears the deployment's `paused_reason` field.